**Planning where a research assistant can run**

A market-research firm is scoping an assistant that works through files and commands by itself. Some of the firm's systems call Anthropic directly and others run on AWS, so the lead developer needs to know where these agent abilities exist and how mature they are.

The tools of Claude Managed Agents are a beta feature, under the beta header `managed-agents-2026-04-01`. They are offered in beta on three platforms: the Claude API, Amazon Bedrock and Claude Platform on AWS.

One difference matters for a research product. On Amazon Bedrock, the web fetch and web search tools are not available, although an agent there can search with AWS's Web Search Tool through Amazon Bedrock AgentCore Gateway. The developer's plan should record the beta status and header, and account for that gap if Bedrock is chosen.